**Who does the work when Claude's history is compacted**

Replacing a long Claude conversation with a summary involves three jobs: noticing that a token threshold is exceeded, requesting the summary, and swapping out the messages. In a user-driven conversation without tools, the developer writes the threshold check, makes an explicit API call for the summary and replaces the list by hand; this is the manual chat loop. For an agent that uses tools, the Anthropic Python SDK performs each job itself, which the November 2025 Claude Cookbook describes as automatic compaction through `tool_runner` and its `compaction_control` parameter.